**Q: Windows. Claude Code's background service fails every time with `exited before it became reachable`. Fix?**

On versions before v2.1.257, one cause was a stale `daemon.lock` file. Such a lock made every start of the background service fail with that message until you deleted `~/.claude/daemon.lock`, so deleting it is the fix for that cause on an older build.

Claude Code v2.1.257 started replacing a stale lock on Windows in two cases: when the file was written before the machine last booted, and when the process ID recorded in it now belongs to a different process. On v2.1.257 or later, you don't need to remove a lock of either kind by hand. The service is used for background sessions in agent view (`claude agents`), which is in research preview.